`content` from a Claude Messages API response becomes an `assistant` message on the next request, and it should make that trip unedited. The array isn't always text alone. It can also hold `thinking` blocks and `tool_use` blocks. During tool use, those blocks must go back exactly as they came, so an application appends the whole array to `messages` without filtering or rewriting entries.